The sample Prior Authorization Review on Anthropic's healthcare page uses illustrative data to show Claude's output for a robotic-assisted peripheral lung biopsy request. Claude validates the provider's identifier (NPI), the procedure code (CPT 32405), the ICD-10 code (R91.1), and the coverage policy (LCD L38319). It then checks four medical necessity criteria against the documentation, marks each as met, and recommends approval. An audit trail closes the review, citing the NPI Registry MCP, the ICD-10 Database MCP, the CMS Coverage Database MCP, and uploaded files.